**What a Tres Finance ERP rule can match on**

Conditions for an ERP rule sent to Tres Finance are expressed through the array fields `assetClassNames`, `wallets`, `senders`, `recipients`, `platforms`, `tags`, `actions`, `contracts`, `specificIds`, `walletTagsSenders`, `walletTagsRecipients`, `financialActionGroups`, `contactGroupsSenders` and `contactGroupsRecipients`, along with `isInternalTransfer`, `fromDate` and `toDate`. An asset class is described by five properties:

```json
{"id": "Ethereum#verified", "name": "Ethereum", "symbol": "ETH", "isVerified": true, "assetClassId": null}
```

All of these fields sit in the `filters` object of the upsertRule mutation's input, which the TRES Finance plugin's tres-erp-rule-suggestions skill uses to apply rules via MCP.